Months of shoot scheduling pile up in a film production assistant on Claude Fable 5.1. The app discards old turns itself, yet the crew wants the model's reasoning from the recent turns to carry forward.

On the Claude API, preserved thinking verifies a replayed `thinking` block only against an unchanged earlier conversation. After client-side truncation or keep-tail compaction, the retained turns' thinking verifies only behind an on-demand compaction block, under the `compact-2026-09-04` beta. A sliding window that takes this route has to summarize the older turns rather than only drop them.

Three other approaches avoid the break:

- server-side compaction;
- context editing;
- simple compaction, where the request holds a summary plus the new turn and replays nothing older.

Simple compaction sends none of the earlier turns, so on-demand compaction is the client-side option that matches the crew's wish to keep recent thinking.